**How far to trust the `source` object in Inference hooks**

The `source` object in an Inference hooks request has two fields, `application` for the Claude product and `client` for the kind of app, and both are advisory routing metadata. Neither is a trust boundary. Their values can depend on what the app says about itself, and Anthropic doesn't verify that. The AI security server of a Claude Enterprise organization shouldn't let a security-critical allow or deny decision rest on these fields alone.